**The MCP App server's two jobs**

An MCP App server, the back end of an interactive UI built on the Model Context Protocol, has two responsibilities. It registers a tool whose definition includes the `_meta.ui.resourceUri` field, which holds the URI of the app's UI resource. It also registers a resource handler that serves the bundled HTML. In TypeScript, the helpers `registerAppTool` and `registerAppResource` from `@modelcontextprotocol/ext-apps/server` carry out these two registrations.